Plugin scope in the Claude Desktop Code tab has three options: your user account, a specific project, or local-only. Plugins are the reusable packages that add skills, agents, hooks, MCP servers, and LSP configurations to Claude Code. Scope affects where a plugin is available, because one installed on your computer at user or local scope isn't available in cloud sessions. WSL sessions have no plugins available at all.